**Q: After my `tool_runner` hits `max_iterations`, I append the final message to the history and send a wrap-up request. The API rejects it. I assumed the last message always needs adding by hand.**

That assumption is the bug. When the iteration budget of the Anthropic Python SDK's beta `tool_runner` runs out, the runner has already appended the final assistant message and its tool results to the transcript. Adding the message again duplicates its tool calls, and the API rejects the transcript.

The Claude Cookbook zoom-tool recipe checks the role of the last message first, and it appends `final.content` only when that role is not `user`:

```python
final = runner.until_done()

snapshot = {}
runner.set_messages_params(lambda params, _out=snapshot: (_out.update(params), params)[1])
transcript = list(snapshot["messages"])
if not (transcript and transcript[-1]["role"] == "user"):
    transcript.append({"role": "assistant", "content": final.content})
```

Append your wrap-up request as a user message after this check.